Breaking a rule and exceeding a limit lead to different error types for a dynamic workflow run in Claude Managed Agents (beta). Depending on the limit, the run ends with `timeout_error`, `thread_limit_error` or `unknown_error` in `result.error.type`. A violated workflow rule that isn't a limit is classed with failures of the workflow itself. That class also includes failing workflow code and a thread failure, or a failure to create a thread, that the workflow allows to end the run. Its value is `program_error`.